An IT administrator at a logistics company wants a script to set up a new group for the warehouse planning team in their Claude Enterprise tenant. The Claude platform's organization API handles this with the Create RBAC Group endpoint:

```
POST /v1/organizations/rbac_groups
```

The call creates an RBAC Group inside the Claude Enterprise tenant. Every group has a source type that records where it came from, and a group made through the API gets the source type `"direct"`. The other value, `"scim"`, marks groups provisioned by an identity provider. The distinction matters to the administrator later on, because the API cannot rename `"scim"` groups or change their membership. The warehouse planning group, made by the script, will be a `"direct"` group.